A sales enablement trainer collected model customer conversations in a Claude project and asked new hires to read them. She has been tracking readership with a show of hands at the Monday meeting.

Her administrator can get firmer numbers from the Claude Compliance API activity feed, which records a `claude_chat_viewed` activity when a user views a Claude.ai chat conversation:

```
GET /v1/compliance/activities?activity_types[]=claude_chat_viewed
```

In each result, `claude_chat_id` is the conversation that was viewed, for example "claude_chat_01Ab...", and `actor` is the viewer. `claude_project_id` gives the project the chat belongs to, if any, in a form such as "claude_proj_01Ab...". That field is optional and nullable, since not every chat belongs to a project. Keeping the results whose `claude_project_id` matches the training project and counting them by `claude_chat_id` shows which examples were opened.